**`organization_creation_blocked` and `member_invites_enabled`**

`organization_creation_blocked` ("Restrict organization creation") is a Boolean from the Claude Compliance API endpoint `GET /v1/compliance/organizations/{organization_id}/settings`. It reports whether people with an email address on a verified domain are blocked from creating organizations, personal accounts included. Because it describes the whole parent organization, it is returned only to API keys that are not restricted to a single organization, and it is true only while the parent organization has a verified domain. A different setting, `member_invites_enabled` ("Member invites"), reports whether members can invite people by email.